"Experimental" reads the label beside a settings toggle in a carpentry-quoting app. The toggle has the server drop old lumber-price lookups from long quoting sessions. The product manager wants the label gone and asks whether moving from `claude-sonnet-5-6` to `claude-opus-5-6`, or from the Claude API to Amazon Bedrock, would land on a stable version.

Neither move changes the status. The toggle controls context editing, which selectively clears content such as old tool results from conversation history. Context editing is in beta on every model, including both of those, and in beta on every platform that supports it, including the Claude API and Amazon Bedrock.

The API that offers it is the Messages API: the app sends `context_management` to `/v1/messages` with the required beta header `context-management-2025-06-27`. The developer leaves the label on the toggle.